**Q: I'm on Windows. Do the steps for creating the Rust MCP weather project differ from what Mac and Linux users run, and which files do I edit?**

The project-creation commands for the Rust Model Context Protocol (MCP) weather server are identical on Windows, macOS and Linux:

```bash
cargo new weather
cd weather
```

Two files matter after that. `Cargo.toml` is where you add the dependencies, including `rmcp`, the MCP SDK for Rust. `src/main.rs` holds the server code, starting with the imports and constants at the top of the file. The step that does differ on Windows comes earlier: you install Rust by downloading and running `rustup-init.exe` from https://rustup.rs/, where macOS and Linux users run the `curl` install script. Any platform needs Rust 1.88 or higher.